**Q: I heard `output_format` was dropped in v1 of the Anthropic Python SDK. Do I have to rewrite every structured output call?**

Only some of them, depending on what you pass. A schema dict given as `output_format={...}` must become `output_config={"format": {...}}`, and that holds for any message method or helper. Passing a class is different: helpers keep `output_format=Model` for that purpose.

```python
# Schema dict, before (0.x)
client.messages.create(..., output_format={...})

# Schema dict, after (v1)
client.messages.create(..., output_config={"format": {...}})

# Class passed to a helper, still valid in v1
client.messages.parse(..., output_format=Order)
```

Here `Order` stands for your own class. Search for `output_format=` and change the calls whose value is a dict.